A two-lawyer legal team at a software company is preparing its first acquisition. They have no subscription to a contract-analysis product, and the paralegal, Sam, asks whether they must buy one before starting diligence.

They don't have to. The Corporate Counsel Plugin (corporate-legal) in Anthropic's claude-for-legal repository includes a skill called ai-tool-handoff, an integration with Luminance or Kira that provides bulk extraction plus a QA layer. That handoff is optional.

The choice is governed by the practice profile, the plugin's configuration file:

```
~/.claude/plugins/config/claude-for-legal/corporate-legal/CLAUDE.md
```

If the file says no tool, all extraction runs through the direct skill, with nothing handed to Luminance or Kira. Sam's step is to make sure that the profile says so. The team can re-run setup, edit the file directly, or tell a skill to record the position.